"Where do I actually send people?" asks the developer of a dog-walking marketplace, who has placed a Claude login button on the home page but left its click handler empty.

Sign in with Claude, a Beta Service whose endpoints and parameters can change, has one address for this: the authorization endpoint, `https://auth.claude.com/oauth/authorize`. On that page the dog owner signs in to Claude and approves the marketplace's app. The marketplace's back end gets the browser there by answering the button click with a 302 redirect. In Python, once the query string is built from the client ID, redirect URI, scopes and per-sign-in values, the target is:

```python
AUTH = "https://auth.claude.com"
redirect_to = f"{AUTH}/oauth/authorize?{query}"  # answer the click with a 302 to this URL
```

After the owner approves, `auth.claude.com` redirects the browser back to the marketplace's redirect URI with a one-time code.